**Q: What sample prompt ships with the Claude Cookbook recipe on generating synthetic test data?**

A: It is a customer support bot for Acme Corporation. The Python recipe "Generate synthetic test data for your prompt template" defines a template with two variables, which are placeholders in double curly brackets. `{{DOCUMENTS}}` holds an FAQ of policies inside `<documents>` tags, and `{{QUESTION}}` holds the customer's query inside `<question>` tags. The template asks Claude to answer using details from the policies:

```python
prompt_template = """You are a customer support bot for Acme Corporation.
Here is an FAQ with Acme's relevant policies:
<documents>
{{DOCUMENTS}}
</documents>
Please respond to this customer support question using details from the policies:
<question>
{{QUESTION}}
</question>"""
```

This template is a stand-in, and you replace it with your own.